Priya runs growth at a direct-to-consumer skincare brand. Her chief financial officer keeps asking which advertising actually caused extra sales, rather than which ads happened to appear before a purchase. She already works in Claude and wants a measurement product that connects to it.

Lifesight, listed in the Claude marketplace on claude.com, addresses that question. It describes itself as an agentic marketing measurement platform that combines two methods, Marketing Mix Modeling (MMM) and Causal Attribution. Lifesight says the combination measures incremental marketing ROI, forecasts outcomes and optimizes budgets, and helps teams make confident budget decisions. Incremental ROI is the figure her CFO is asking about: the return that marketing added.

Priya can use the Add to Claude link on the Lifesight listing, provided her company has a Lifesight account with a populated workspace.